Cleaning verification lines out of a prompt is only part of the job when moving an agent to Claude Opus 5. The code around the model can impose the same redundant checking, for example by running a separate verification step after the task. Since Claude Opus 5 already checks its own work, the advice that applies to the prompt applies there too: delete the step, which saves tokens at no loss in quality. The thing to look for is legacy harness scaffolding that inserts separate verification steps.